A computational biologist hopes to copy a ready-made helper that pairs chromatin peaks with nearby genes and returns a table. The scvi-tools skill's MultiVI reference, in the bio-research plugin, includes a function with that aim, but it is only a sketch:

```python
def link_peaks_to_genes(model, mdata, distance_threshold=100000):
    rna_imputed = model.get_normalized_expression()
    atac_imputed = model.get_accessibility_estimates()

    # Correlate peak accessibility with gene expression
    # for peaks near gene promoters
    # ... (requires genomic coordinates)

    return peak_gene_links
```

`model` is a trained MULTIVI model and `mdata` is the multiome MuData object. `distance_threshold` is the maximum distance in base pairs for linking a peak to a gene, 100,000 by default. The intended return value is a DataFrame of peak-gene links. The correlation step is left unimplemented, so he must write it himself and supply genomic coordinates before the function can return anything.